# Team lint rules for Claude refusal fallback configuration

These rules apply to code that uses the beta client-side refusal fallback middleware in a Claude SDK. Each one flags a configuration that looks harmless in review.

**Rule 1: no `fallbacks` field on requests handled by the middleware.**
The middleware's list entries copy the shape of `fallbacks` entries, yet the parameter itself is forbidden on the request. Setting it raises an SDK error before anything is sent.

**Rule 2: an empty fallback list needs a comment.**
With zero entries, the middleware is off. Authors should confirm that this is intended.

**Rule 3: an empty `betas` list needs a comment too.**
This option, found in Python, TypeScript, C#, Java and Ruby, is not an off switch. Emptying it stops the middleware from sending betas, and refusals then come without a credit token.

**Rule 4: review effort and `speed` for every entry.**
These settings reach the fallback model as they are. If the model doesn't support the effort level or `speed`, it returns its 400 error. Put suitable values on the entry. For streaming in TypeScript, C#, Java and Ruby, remember that only `model` and `speed` from an entry apply.

**Rule 5: flag `between_tools`.**
A request with `thinking: {"type": "between_tools"}` is the one case that the middleware alters. The retry sends `disabled`, unless the entry's own `thinking` applies.

**Rule 6: state `thinking` explicitly when it matters.**
A request without the field inherits the fallback model's default, and Claude Opus 4.8 defaults to no thinking. To preserve thinking, include this on the request:

```json
{"thinking": {"type": "adaptive"}}
```